**Q: I'm nervous about this. If I tell Claude to launch a campaign through AdWhispr Ads, doesn't it go live and start spending my money straight away?**

No. According to its Claude marketplace listing, the AdWhispr Ads plugin creates every campaign in a paused state, with a preview-and-confirm step. The listing's stated result is that nothing spends until you explicitly resume the campaign. Asking for a launch and starting the spend are therefore separate actions: the launch produces a paused campaign, and spending waits for your explicit resume.